**Q: When pulling structured data from an image with LlamaIndex and Claude, how should I word the prompt? Do I have to list every field myself?**

The Claude Cookbook's "Multi-modal" notebook (March 8, 2024) lists no field names in its prompt. Its template, stored in the Python variable `prompt_template_str`, states the task, narrows it to one fund, and closes by asking for JSON that matches a Pydantic schema:

```python
prompt_template_str = """\
Can you get the stock information in the image \
and return the answer? Pick just one fund.
Make sure the answer is a JSON format corresponding to a Pydantic schema. The Pydantic schema is given below.
"""
```

The fields are defined separately, in the Pydantic classes `TickerInfo` and `TickerList`. Both the template and `output_cls=TickerList` are handed to `MultiModalLLMCompletionProgram.from_defaults`, LlamaIndex's multi-modal Pydantic program, which uses `AnthropicMultiModal` as its LLM.